**Long conversations in remote VS Code windows**

Claude Code for VS Code sped up the loading of long conversations in version 2.1.334, released December 1, 2026. The improvement was for remote windows, meaning SSH, WSL and containers, where long conversations finished loading faster. It came with two conditions: the account was on a Pro or Max plan, and no mods were installed.